**Q: Do I have to hand-build the escalation from a smaller Claude model to a stronger one, or is there a switch?**

The platform has a feature for it. In the advisor strategy, an executor model runs the loop and consults a frontier model for plans and corrections, and how you turn it on depends on where you build:

- **Claude API requests:** add the advisor tool, a beta feature, to your request.
- **Claude Managed Agents:** give the session an advisor.
- **Claude Code:** it also supports escalating hard decisions with the advisor tool.

Turning it on doesn't guarantee that the executor will use it. The tool's definition adds about 1,000 prompt tokens per request even with no consultations, so measure the consult rate on your own tasks.